Claude Platform on AWS and Claude Managed Agents for Amazon Bedrock are two offerings that sit alongside Claude in Amazon Bedrock, which runs on AWS-managed infrastructure at the `bedrock-mantle` endpoint. Claude Platform on AWS is the alternative that Anthropic operates, and its billing goes through AWS Marketplace. Claude Managed Agents for Amazon Bedrock serves a different purpose, which is running agents on Amazon Bedrock.